**Sending a follow-up question to the cookbook research agent**

A follow-up such as "What are some of their products?" depends on an earlier question to say whose products are meant. To keep both turns in one conversation with the Python research module from the September 12, 2025 Claude Cookbook recipe on the Claude Agent SDK (`research_agent/agent.py`), set `continue_conversation=True` on the later `send_query()` call.

```python
from research_agent.agent import send_query

result1 = await send_query("What is Anthropic? Only do one websearch and be concise")
result2 = await send_query("What are some of their products?", continue_conversation=True)
```